**Q: I assumed the sharing event for a Smart Report lists everybody who currently has access. The list looks too short.**

The event describes the change itself. In Claude's Compliance API feed (`GET /v1/compliance/activities`), the `claude_insights_report_sharing_updated` activity is recorded when sharing changes for a Smart Report, which is an aggregate analysis of organization usage. It has two optional arrays of member IDs, each ID shaped like "user_01HX...".

`added_account_ids` holds the members who were granted access by this change, and `removed_account_ids` holds the members whose access this change removed. So if one person was added to a report that others could already open, `added_account_ids` names only that person. The activity's `report_id` tells you which report was affected.